**Steps to attach a server to Claude Science**

Getting Claude Science code onto a server, lab machine, or cluster takes a command run in that machine's terminal. During setup you log in with the Claude account and organization you already use, and say yes to each prompt, except that a Mac user says no to the GPU prompt unless the GPU is needed. Afterward you choose the machine and select **Start new chat**. Both the command and that machine list come from **Add compute** under **Remote compute** at claude.ai/science, the entry point for remote control.